**`workspace:manage_tunnels` does not cover the Messages API**

The `workspace:manage_tunnels` scope goes on the Workload Identity Federation rule used for programmatic setup of MCP tunnels on Claude Platform, a research preview. It grants no access to the Messages API. A Workload Identity Federation token that calls a tunneled Model Context Protocol (MCP) server through the Messages API needs the `workspace:inference` or `workspace:developer` scope, for the workspace where the tunnel was created.